**When the virtual machine group's name won't resolve**

A Windows computer that lacks enabled virtualization features cannot resolve the name `NT VIRTUAL MACHINE\Virtual Machines`. This gets in the way of adding that group to **Log on as a service**, the right it needs for Claude Desktop's virtual machine. The solution is to open the Group Policy Management console on a computer with Hyper-V enabled; the machines where Claude Desktop runs can stay without Hyper-V. Searching is not the way to pick the group. Enter its complete name by typing it into **Add User or Group**.